**Troubleshooting: member writes rejected by the Claude Enterprise Admin API**

These entries cover write requests under `/v1/organizations/users` for Claude Enterprise (claude.ai) organizations.

**A role update returns 400.** `POST /v1/organizations/users/{user_id}` can set only `user` or `managed`. Check three causes:

- The target currently holds an administrative role, meaning `owner`, `membership_admin` or `primary_owner`.
- The request tries to grant one of those roles. Administrative roles are handled in claude.ai organization settings.
- The organization's identity provider controls roles through advanced SSO or advanced SCIM provisioning.

To see the target's current role, read the member first. `GET /v1/organizations/users/{user_id}` needs the `read:members` scope, and in the Python SDK it is:

```python
import anthropic

client = anthropic.Anthropic()
user = client.organization.users.retrieve("user_01AbCdEfGhIjKlMnOpQrSt")
print(f"role: {user.role}")
```

**A removal doesn't go through.** `DELETE /v1/organizations/users/{user_id}` can't remove anyone with an administrative role. It also answers 400 when membership is managed by the identity provider (SCIM), and in that setup the identity provider is the only place to remove the person.

**A sign-out returns 400 and the message names a header value.** `POST /v1/organizations/users/{user_id}/sign_out` is a beta endpoint, and the request lacked `anthropic-beta: admin-user-sign-out-2026-10-08`. Add the header to the HTTP request. The SDK and the `ant` CLI supply it without extra code, and raw HTTP with the header is the fallback for versions that don't yet include the endpoint.

Error bodies for all of these use the standard Claude API error shape.